# Code review: a hook return value in the Python Agent SDK

A pull request adds this hook callback to an app built on the Python Agent SDK (`claude-agent-sdk`). A hook callback runs on an event and returns a dictionary that tells the CLI what to do.

```python
async def halt_run(input_data, tool_use_id, context):
    return {
        "continue_": False,
        "suppressOutput": True,
        "decision": "deny",
        "systemMessage": "Build directory is missing",
    }
```

**The type.** Return values are typed `HookJSONOutput = AsyncHookJSONOutput | SyncHookJSONOutput`. This dictionary is the synchronous kind, `SyncHookJSONOutput`, made up of control fields, decision fields and an optional `hookSpecificOutput`.

**`continue_`: keep it as written.** Another reviewer asked to remove the underscore, but Python code should use `continue_`. The SDK turns it into `continue` on its way to the CLI. The field says whether to proceed and defaults to `True`.

**`suppressOutput`: delete it.** The key is part of the type but has no effect.

**`stopReason`: add it.** This is the message used when continue is `False`, and the callback sets none.

**`decision`: fix the value.** The top-level `decision` field allows only `"block"`, so `"deny"` is invalid there. If a block is intended, pair it with `reason`, which explains the block.

**`systemMessage`: fine.** It holds a warning for the user.

All six of these fields are optional. The author only wanted to stop the run, so the revision drops `decision`:

```python
async def halt_run(input_data, tool_use_id, context):
    return {
        "continue_": False,
        "stopReason": "Stopped: build directory is missing",
        "systemMessage": "Build directory is missing",
    }
```